**We have a pile of manual controls to sign off in Security posture, and I'd love to script it. Which Compliance API call creates an attestation?**

There isn't one. The Compliance API can read Security posture attestations but cannot make them. An attestation is a person's recorded statement of how the organization stands on a control, and it has to be entered on the Security posture page in claude.ai **Organization settings** by someone who is able to attest.

Your script can still cover the reading side. The Activity Feed records an activity when someone attests to a control, changes an attestation, or clears one, and reading those activities takes the `read:compliance_activities` or `read:org_audit` scope. The sign-offs themselves happen on the page.